**Textbook passage: failures that report success**

Error handling usually watches for exceptions and bad status codes. Refusals on Claude Platform pass that kind of monitoring unnoticed, on the Claude API as well as on Amazon Bedrock, Claude Platform on AWS, Google Cloud, and Microsoft Foundry. A refusal is a response in which a model, for example `claude-opus-5-6`, declines the request, and it can hide in four ways.

First, the status is 200. The signal is `stop_reason`, which holds `refusal`. If the model produced no output before declining, `content` has no elements, so code must test `stop_reason` ahead of reading content.

Second, batches count a refusal as a success. The result type of a refused batch request is `succeeded`, which explains how a batch can show zero errors and still lack some answers. Every succeeded result needs its `stop_reason` inspected, after which the refused requests are gathered and sent again.

Third, the descriptive fields can be blank. When a refusal corresponds to no named category, `category` and `explanation` are both `null`, and they stay that way on a retry. Detection built on the category therefore misses these cases:

```python
# Python: reliable for named and unnamed categories alike
def reply_or_notice(response):
    if response.stop_reason == "refusal":
        return "This request could not be completed."
    return response.content
```

The notice is the application's own text, since the response may supply none.

Fourth, an application with fallback, the retry of a declined request on another model, may have paths that bypass it. Retry handlers, background workers, and subagents can each send a request without fallback. The client-side middleware has a fixed reach as well: calls to the beta Messages methods are the only ones it handles.